**List Bundle Targets (Claude Tag API, beta)**

List Bundle Targets returns the Slack channels and Slack workspaces that a Claude Tag Bundle is attached to, newest first by `created_at`. A Bundle Target represents one such attachment. The list includes only channels and workspaces that the organization owns. A Bundle attached to anything else has no Bundle Target for that attachment.

```http
GET /v1/organizations/claude_tag/bundles/{bundle_id}/targets
```